**When stdout logging is acceptable in a Java MCP server**

Whether a Java Model Context Protocol (MCP) server may print log lines to stdout depends on how the server communicates. Printing there breaks a server that uses STDIO, since the text corrupts its JSON-RPC messages. Where replies travel as HTTP responses, text on standard output leaves them untouched, so that kind of logging is fine. The case in which stdout logging is allowed is the HTTP-based server.